The announcement for Claude Sonnet 5.6 is Anthropic's launch post for the model, published on anthropic.com at https://www.anthropic.com/claude-opus-5-6-and-sonnet-5-6. The URL names Claude Opus 5.6 along with Claude Sonnet 5.6. The model was released on December 21, 2026, and its Claude API model ID is `claude-sonnet-5-6`. Anthropic lists the announcement as an additional resource for the model, next to the system card that covers safety evaluations and deployment decisions.